**Project sharing in Claude**

Project sharing lets a Claude user give other members of their organization access to a project, which supports collaboration and knowledge sharing. It is available on Claude for Work plans, meaning the Team and Enterprise plans. As an example, a brand team can build a project containing voice and tone guidelines and share it, helping anyone at the company write like a marketer.